**`workspace_id` on environment token activities (Claude Compliance API)**

`workspace_id` is an optional, nullable string on the `environment_token_minted` and `environment_token_revoked` activities returned by `GET /v1/compliance/activities`. These Claude Compliance API activities cover environment access tokens, known as environment keys in the Claude Console. The field holds the tagged ID of the workspace given when the token was generated or revoked. It is unset when no workspace was given, which means the organization's default workspace, if any.